**Q: My script already pulls Claude analytics fine. To add the Compliance API, I figured I'd reuse the same credentials and change the URL. Anything wrong with that plan?**

A: The plan skips a step. Access to the Compliance API has its own setup, because audit and compliance data uses its own key types. Having working analytics credentials does not mean that setup is done.

The analytics side uses two kinds of key: a Console Admin API key for the Claude Code Analytics API, and an Analytics API key (created in claude.ai with the `read:analytics` scope) for the Claude Enterprise Analytics API. Treat Compliance API access as a separate provisioning task, and follow the "Set up the Compliance API" guide:

https://platform.claude.com/docs/en/manage-claude/compliance-api-access